**Self-hosted sandbox memory: status, header, and retention together**

Self-hosted sandbox memory, meaning memory stores attached to Claude Managed Agents sessions that run in your own sandboxes, is a beta feature of the Claude API. Its beta header is `managed-agents-2026-04-01`. It isn't eligible for zero data retention (ZDR), with a single exception for self-hosted Managed Agents under Legacy ZDR. Sessions are stateful resources, and a session's transcript persists until you delete it.